Dictation and voice mode are two separate features of the Claude mobile apps for iOS and Android. Dictation converts speech into text: the user sends the result as a written prompt, and Claude replies in text. Voice mode is a full spoken conversation, in which the user talks to Claude and Claude talks back. In voice mode, Claude can also use the user's connected tools.